**Q: Before I try the Claude Cookbook RAG tutorial, which vector database service do I need to sign up for?**

You don't need one. The Claude Cookbook's retrieval augmented generation (RAG) guide, published July 2, 2024, uses an in-memory vector database: a custom Python class named `VectorDB` that holds the embeddings (numeric vectors representing each chunk of text) and their metadata in Python lists. You create one by giving it a name:

```python
db = VectorDB("anthropic_docs")
```

You do need API keys from Anthropic and from Voyage AI, which generates the embeddings. The in-memory class is what the guide chose for its example, and it notes that a production application may want to use a hosted vector database solution instead.